Chats, projects, artifacts, connectors, and skills are the five things Anthropic said Cowork users would find in place after a September 16, 2026 product change. For people who mainly rely on chat, the company said no change of habit was required, and suggested handing over the next report or deck when they want to try something bigger. The change in question folded Claude Cowork and chat into one Claude.